**How long a transcript lasts after an agent's work is done**

Until someone deletes it, the transcript of a Claude Managed Agents session remains, because a session is a stateful resource. This holds for a session in which an agent authenticates to an MCP server under its own identity, which is what workload authorization grants (beta) provide. Their status for zero data retention (ZDR) is "not eligible", unless Managed Agents is self-hosted under Legacy ZDR.